**Controlling who may cache an MCP response**

HTTP separates responses that any cache may hold from those meant for one user's cache through `Cache-Control: public` and `private`. The Model Context Protocol draws the same line with a result field accepting `"public"` or `"private"`. Omitting it is treated as `"public"`, so a server that leaves the field out permits shared caches to hand the response to any user. The field is `cacheScope`, defined in SEP-2549 (created 2026-04-09), a Final proposal kept as a record of the accepted design.